One codebase powers a hotel concierge bot that some clients host through Google Cloud and others through Microsoft Foundry. The developer wants quicker Claude Fable 5.2 replies on both and assumes that a single switch will do.

The feature is fast mode, and it is turned on in two different ways.

On Claude Models on Google Cloud, Claude Fable 5.2 takes `speed: "fast"`. That holds for the Anthropic managed offering and for the Google managed one, where Google Cloud sets the prices.

On Claude in Microsoft Foundry, fast mode is supported for deployments hosted on Anthropic, and it has its own model ID. Requests go to a `claude-fable-5-2-fast` deployment, and `speed` is left out.

The bot therefore needs a branch: add the `speed` setting for Google Cloud clients, and pick the fast deployment with no `speed` for Foundry clients.